**Q: What happens if I paste a spec sheet into the commerce-agents merchant agent and it only covers half the fields?**

The catalog-listings skill in Anthropic's anthropics/commerce-agents repository addresses this case for any spec sheet or note that the operator pastes. It asks Claude to do two things in the same reply. First, the facts from the pasted material go into the listing, written in the brand voice. Second, the fields that the material does not cover are listed as open questions. You would therefore see proposed listing content built from what the sheet does say, alongside the questions about what it leaves out, without a separate round for each.